**How do I word a task so an exact-match check works?**

I want to compare Claude's output directly to an expected value. What should the prompt look like?

Design the task so the only acceptable output is the value itself. The code-based grading example in the Claude Cookbook recipe "Building evals" (March 3, 2024), which uses `claude-opus-4-8`, gives Claude a statement about an animal and asks for its number of legs. The prompt closes with these two sentences:

```
How many legs does the animal have? Return just the number of legs as an integer and nothing else.
```

Because the prompt requests a bare number, an exact-match grader can compare the output with the golden answer, the expected value, such as "2" for "The animal is a human."